A student building a virtual office-hours page wants to skip writing a backend. His plan is to put the Zoom app's secret into the page's JavaScript and compute the credential for joining a meeting right there in the browser.

The Meeting SDK runbook in the Zoom plugin of Anthropic's knowledge-work-plugins repository rules this out. A Zoom Meeting SDK join relies on a signature, and the runbook says to generate that signature server-side using the SDK Secret. It also says never to expose the SDK Secret in browser code.

His project therefore needs a small server that holds the SDK Secret and offers a signature endpoint. The frontend fetches the signature from that endpoint and uses it for the join through `ZoomMtg` or `ZoomMtgEmbedded`, while the secret stays on the server.